**Glossary for managing long conversations with Claude's preserved thinking**

These entries apply to Claude API models with preserved thinking, among them Claude Opus 5.6, Claude Sonnet 5.6 and Claude Haiku 5.5.

**Prefix check.** The test of whether a thinking block still follows the system prompt, tools and messages it was produced after. A request that fails it can get a 400 error.

**On-demand compaction.** The feature in which the API, not your code, summarizes older turns. Recent turns keep their thinking, provided that compaction's conditions for kept thinking are met.

**Compaction block.** What on-demand compaction returns. It becomes the start of `messages`, and the messages it summarizes are removed.

**Cut.** A trim made by your own code, with a summary you wrote or with none. The turns that survive now follow a different history, so their thinking is invalid. The same thing happens at every later cut, which is the argument for rare, large ones.

**`"drop_block"`.** The value you can send after a cut as the alternative to removing the kept turns' thinking yourself.

**Context editing.** The feature to use when the material to clear is old tool results. It replaces hand-written cutting or summarizing for that job.

**Gap.** A missing thinking block with thinking blocks still present before and after it. Every block records the one it was produced after, so a gap invalidates what follows. The permitted omissions are the oldest blocks, the newest blocks, or the whole set. Claude loses the omitted reasoning, and an omitted block must not return in a later request.

**Adjacent thinking blocks.** Thinking blocks in one turn with no other block separating them. They are checked as a group, so omit the entire group or none of it.